A choir director named Tobias heard that Claude could work with his iPhone's apps, and he went looking for a special command to switch it on mid-chat. He doesn't need a command. In the Claude iOS app, Claude itself determines when an app integration such as messaging, calendar or reminders would be helpful and suggests it automatically.

Tobias can simply write, "Help me write a text to the altos about Thursday's rehearsal." The suggestion appears as a card or prompt inside the conversation, which he reviews and then acts on, for example by tapping a message card to open Messages. These integrations work on all Claude plans, with two exceptions: Team and Enterprise members can't currently access the location tool, and health features are a US-only beta for Pro, Max and Ultra plans.